Priya runs IT for a regional law firm, and the managing partner keeps asking which of the firm's Claude projects people actually use. So far she has been emailing team leads and pasting their guesses into a spreadsheet.

Since the firm is on a Claude Enterprise plan, the Claude API can answer directly through its beta Get Chat Project Usage endpoint, `GET /v1/organizations/analytics/apps/chat/projects`. It returns activity metrics for each chat project in the organization for a given day, sorted by project ID, and it splits long results into pages with a cursor. The endpoint is available to Enterprise organizations, and Priya needs an API key that has the `read:analytics` scope.

```bash
curl "https://api.anthropic.com/v1/organizations/analytics/apps/chat/projects?date=2026-03-10" \
    -H 'anthropic-version: 2026-10-21' \
    -H "Authorization: Bearer $ANTHROPIC_API_KEY"
```